Silence after applying for free Claude API research credits is itself the answer: no message from Anthropic means the application was not approved. Successful applicants, by contrast, get a notification promptly once the monthly review is done, and that review falls on the first Monday of the month. This is how Anthropic communicates outcomes in the External Researcher Access Program for AI safety and alignment researchers.